At a logistics firm, all outbound traffic has to pass through the company's proxy server. The network engineer wants to keep that route for commands Claude runs and still restrict which sites those commands can contact.

Claude Code's Bash sandboxing supports both at once. The sandbox has its own network proxy, which filters the hosts that Claude's sandboxed shell commands try to reach, and it can hand traffic on to a corporate proxy. The engineer sets the `HTTPS_PROXY` or `HTTP_PROXY` environment variable to a URL beginning with `http://` or `https://`:

```bash
export HTTPS_PROXY=http://proxy.example.com:8080
```

With the variable set, the sandbox network proxy first checks each host against the allowed and denied domains. Traffic that passes the check is then sent on through the corporate proxy, so the domain lists keep applying.